The `--since 2m` option limits `docker compose logs` to the most recent 2 minutes of output. It appears in the command that checks a test tool call through a Claude Enterprise MCP tunnel on Docker Compose:

```bash
docker compose logs --since 2m mcp-proxy | grep "request completed"
```

Here `mcp-proxy` is the proxy in the tunnel stack, and `grep` keeps only its `request completed` lines. Run the command no later than 2 minutes after a member asks Claude to use one of the connector's tools, because an older call falls outside the window that the command prints.